A helpdesk technician copied a list of approved servers into `/Library/Application Support/ClaudeCode/managed-settings.json` on a developer's Mac. The developer, signed in to Claude Desktop with a Claude account, can still connect to a server that isn't on the list. The JSON is valid and the path is right.

The Mac also has Claude Code's mobile device management (MDM) policy, the `com.anthropic.claudecode` managed preferences domain, and the company already sets a policy key there. That explains the symptom. When one computer has both an MDM policy and a managed settings file, and any policy key is set in the MDM policy, Claude Desktop by default ignores the SSH settings keys in the file. The fix is to set `sshHostAllowlist` in the MDM policy. The same applies to `sshConfigs` and `disableDesktopLocalSessions`.